**Turning a Go function into a tool Claude can call**

*First time using the Claude Go SDK here. Is there a helper that wraps my function so the SDK calls it for me when Claude wants it?*

Yes: `toolrunner.NewBetaToolFromJSONSchema`. It defines a tool for the tool runner, the beta feature that runs tools when Claude calls them. Import it from `github.com/anthropics/anthropic-sdk-go/v2/toolrunner`. The function takes a name, a description and a handler, in that order. Two values come back, the tool and an error, so check the error before using the tool.

```go
type CalculateSumInput struct {
	A int `json:"a" jsonschema:"required,description=First number"`
	B int `json:"b" jsonschema:"required,description=Second number"`
}

calculateSum, err := toolrunner.NewBetaToolFromJSONSchema(
	"calculate_sum",
	"Add two numbers together.",
	func(ctx context.Context, input CalculateSumInput) (anthropic.BetaToolResultBlockParamContentUnion, error) {
		return anthropic.BetaToolResultBlockParamContentUnion{
			OfText: &anthropic.BetaTextBlockParam{Text: fmt.Sprintf("%d", input.A+input.B)},
		}, nil
	},
)
if err != nil {
	log.Fatal(err)
}
```